**A note to a new teammate on our computer-use agent**

You asked why our Claude Fable 5.1 agent attaches a system message to the end of its requests once tools are running. Here is the background.

Ask Claude Fable 5.1 to fetch several named things and it usually calls the tools in parallel. Our work is different. Nobody lists the next steps; the task merely implies them. In that situation, which covers computer use like ours as well as custom coding agents and bash-and-editor harnesses, the model might ask for independent calls one turn after another.

Our remedy is a short nudge: "First privately list what you need next; then request every item that doesn't depend on another's result in this one response." Position matters. It sits last in the current request, directly behind the user message that returns tool results, and a fresh copy is sent every time results go back.

We send it as a turn-scoped system message, meaning a `role: "system"` entry with `clear_at: "next_user_message"`, which the Claude API clears once a later user message exists. Please leave the older copies alone, because editing or removing them invalidates the thinking blocks that came later.

The feature is a beta, so our call in the Anthropic Python SDK opts in through the `betas` argument on the beta client:

```python
response = client.beta.messages.create(
    model="claude-fable-5-1",
    max_tokens=16000,
    betas=["mid-conversation-system-clear-at-2026-08-21"],
    tools=tools,
    messages=messages,
)
```

Keep that argument in place whenever `messages` contains these entries, since turn-scoped system messages require the header.